# How to Write a Contextual Retrieval Function in Python

Contextual retrieval is a pre-processing step for retrieval-augmented generation (RAG): once a document has been split into chunks, Claude adds context to each chunk before it is stored in the retriever database. This Python function follows Claude Academy's "Claude with Amazon Bedrock" course.

**Step 1: Build the prompt.** Ask for a short situating snippet, wrap the full text in `<document>` tags and the chunk in `<chunk>` tags, and close with an instruction to answer with the context alone.

**Step 2: Send it to Claude.** `add_user_message` and `chat` are the example's helper functions. The first adds the prompt to the `messages` list, and the second sends that list to Claude.

**Step 3: Prepend the answer.** Return the generated text, a newline, and then the original chunk.

```python
def add_context(text_chunk, source_text):
    prompt = f"""
    Write a short and succinct snippet of text to situate this chunk within the 
    overall source document for the purposes of improving search retrieval of the chunk.
    
    Here is the original source document:
    <document>
    {source_text}
    </document>
    
    Here is the chunk we want to situate within the whole document:
    <chunk>
    {text_chunk}
    </chunk>
    
    Answer only with the succinct context and nothing else.
    """
    
    messages = []
    add_user_message(messages, prompt)
    result = chat(messages)
    
    return result["text"] + "\n" + text_chunk
```

**Step 4: Look at what comes back.** The snippet describes structure and relationships: the section that a chunk belongs to, the sections on either side, the scope of the whole report, or an identifier shared with another section. One possible result reads: "This section is from a larger report about a cross-discipline group. It includes mention of INC-2023-04-011, which is also mentioned in the Cybersecurity Analysis section."

Call `add_context` for every chunk, and store the returned text in the retriever in place of the bare chunk.